To find out whether an API such as `shareApp` or `getMeetingContext` is available in the Zoom client that is currently running it, an app can ask the Zoom Apps SDK (`@zoom/appssdk`) for a list. The answer comes back as `{ supportedApis }`, an array holding the names of the available APIs. The method that supplies it is `getSupportedJsApis()`, which the Zoom plugin's API reference for Claude files under Initialization.

```javascript
const { supportedApis } = await zoomSdk.getSupportedJsApis();
```